Porting Anthropic's ticket routing example for Claude between languages changes the name of the variable that holds the customer's message. PHP code calls it `$ticketContents`, while Java, Go, C# and TypeScript call it `ticketContents`. In Python it is interpolated into an f-string that begins "You will be acting as a customer support ticket classification system", through this fragment:

```python
<request>{ticket_contents}</request>
```

The resulting string is `classification_prompt`, and the function that assembles it is `classify_support_request(ticket_contents)`.